`/commit-push-pr` is the complete-workflow command in the Commit Commands plugin for the Claude marketplace. In one step it creates a commit, pushes it to a feature branch and opens a pull request:

```
/commit-push-pr
```

The pull request part depends on the GitHub CLI (`gh`), which must be authenticated before a pull request can be created.